**No SDK method for the EFS project link: what to call instead**

Developers looking for a dedicated Anthropic SDK method that links an Amazon Bedrock project to an Enterprise Frontier Safeguards (EFS) user profile won't find one. The link is made with a custom request: the path holds the profile ID, the body holds the project's ARN and the application token from AWS, and an `anthropic-beta` header accompanies it. Authenticated as an Organization Admin, Python code makes that request with `client.post`:

```python
client = anthropic.Anthropic()

profile_id = "uprof_011CZkZCu8hGbp5mYRQgUmz9"
project_arn = "arn:aws:bedrock:us-east-1:123456789012:project/proj_abc123def456"

link = client.post(
    f"/v1/user_profiles/{profile_id}/providers/aws/bedrock_workspaces",
    cast_to=object,
    body={"workspace_arn": project_arn, "application_token": os.environ["APPLICATION_TOKEN"]},
    options={"headers": {"anthropic-beta": "user-profiles-bedrock-workspaces-2026-10-21"}},
)
```